The Claude apps come in three forms: web, desktop, and mobile. Each one gives access to Claude, Anthropic's AI assistant, and conversations sync across devices. A conversation that begins in the web app therefore also appears in the desktop app and in the mobile app, so a person is not tied to the device where the conversation started.